**What Claude Desktop uses during an OAuth sign-in to an MCP server**

The local listener that receives a user's browser sign-in exists only for the length of that sign-in. Whether the attempt succeeds or fails, Claude Desktop shuts this loopback listener at the end. An administrator who reviews how the app authenticates to managed MCP servers will find two further mechanisms in the same OAuth flow: a `state` value, and PKCE using `S256`.